**Q: It would help our meeting a lot to see the numbers on a map of the shop floor. Can the Claude for Manufacturing morning report do that, and what happens to the floor plan I upload?**

It can, when the plant has a floor plan on file or attaches one. The `daily-production-report` skill then draws each machine's OEE (overall equipment effectiveness), availability and downtime on a schematic of the floor, where that machine sits.

Setup happens once. You attach the floor plan as a PDF or image, which is read once and never stored. A person confirms the resulting layout, and it is saved in the `### Floor layout - <site>` section of the plant profile, also called the plant setup page.